# Node isolation for Claude Managed Agents sandboxes on Kubernetes

Claude Managed Agents self-hosted sandboxes run commands that a model wrote. On Kubernetes, gVisor is the boundary between those commands and the node's kernel. The Helm chart `cma-sandboxes` can only ask for gVisor. Everything else that isolates a node is cluster configuration and belongs to the operator.

**Placement.** Sandboxes get a node pool of their own, tainted so that nothing else lands on it. The dispatcher and every other workload stay off that pool.

**Cloud identity.** Sandbox nodes carry as little identity as possible: a node IAM role or service account that can pull images and write logs and do nothing more. On EKS, an instance metadata hop limit of 1 (IMDSv2 only) keeps a pod away from the node's credentials even if a policy slips. On GKE, metadata concealment or Workload Identity is the control to use, and the sandbox nodes need it anyway.

**Node ports.** A sandbox must not be able to connect to the ports a node listens on, and NetworkPolicy cannot enforce this. Behind those ports are the kubelet, which asks for credentials, sshd, and above all the node agents that DaemonSets put on the pool. DaemonSets usually tolerate the pool's taint, and many of their agents listen without authentication. Where the operator controls node boot, firewall rules installed at every boot close these ports. On GKE, boot is not the operator's and Dataplane V2 leaves every node's ports reachable, so DaemonSets with unauthenticated agents have to be kept off the cluster or off the sandbox pool.

**Upkeep.** A sandbox escape is a bug in gVisor or in the kernel, and both projects ship fixes regularly, so both need to stay current. The chart setting `egress.clusterCIDRs` needs another look whenever the cluster's IP ranges change.